An ID alone is enough to tell a Claude Managed Agents session which agent to use, and a version number can be stated too when the longer shape is chosen. With the `managed-agents-2026-04-01` beta, the compact option is a plain string, `"agent": "agent_abc123"`. The fuller option is an object carrying `type`, `id` and `version`, as in this body for `POST /v1/sessions`. Both options fill the session's `agent` field and refer to an agent that was created earlier.

```json
{
  "agent": { "type": "agent", "id": "agent_abc123", "version": 1 },
  "environment_id": "env_abc123",
  "async_tools": { "type": "enabled" }
}
```